Halfway through a sprint ticket titled "screen studios for no-retention mode", a developer at a game-dialogue tool learns that Anthropic has already told the company its client studios will apply to Anthropic themselves.

The ticket no longer matches the company's situation on Claude Platform. Normally a platform checks which of its own customers ("end customers") are eligible before offering them zero data retention (ZDR) on the covered models. When Anthropic has said that the end customers apply to Anthropic directly, the platform follows the "Let end customers apply for zero data retention" process instead of running that check. Such a platform doesn't get Anthropic's eligibility list, so a 404 error from the list request is expected. Only a platform that Anthropic has told this takes the direct-application route.